**`user.email` and `user.account_uuid` in direct provider deployments of Office agents**

The `user.email` and `user.account_uuid` span attributes identify a Claude.ai user in the OpenTelemetry traces that Office agents send to a custom collector. In direct provider deployments, where the add-in authenticates against Amazon Bedrock, Google Vertex AI, or a gateway, both attributes are absent. The add-in has no Claude.ai user identity in that mode, so it has nothing to write into either field, and a filter on them cannot select a user's spans.